**Using Claude on Bedrock without AWS tooling on the device**

An administrator may want Claude Desktop on 3P, the third-party inference setup of Claude Desktop, to use Claude models on Amazon Bedrock without installing the AWS CLI, creating named profiles or setting up IAM Identity Center on each machine. That calls for a provider that accepts a bearer token in place of the AWS SigV4 credential chain. The one that does is Amazon Bedrock Mantle, Bedrock's Anthropic-native API surface, which, unlike the standard Amazon Bedrock provider, talks the Anthropic Messages API directly.